`output_format=Classification` is the argument that sets the shape of Claude's answer in the Python SDK's structured outputs classification example on Claude Platform. Its value is the Pydantic `BaseModel` subclass itself, written as the bare class name. Structured outputs then makes the response from `claude-opus-5-6` follow the schema that the class describes.

```python
from pydantic import BaseModel

client = Anthropic()


class Classification(BaseModel):
    category: str
    confidence: float
    tags: list[str]
    sentiment: str


response = client.messages.parse(
    model="claude-opus-5-6",
    max_tokens=1024,
    output_format=Classification,
    messages=[{"role": "user", "content": "Classify this feedback: Great product, but the delivery was slow."}],
)
```